VideoDB is a connector listed in the Claude marketplace at claude.com/marketplace/plugins/videodb-connector. Its listing says it lets Claude understand what is said and shown in videos, find the moments that match a request, and turn those moments into playable clips that can be shared. The starting material is either a public video link or a video already held in the user's VideoDB library.